**Opening the session's plan in Claude Code**

*Question:* I assumed `/plan open` just displays the plan and changes nothing else. After I ran it, though, the plan came up in my editor and Claude Code was in plan mode. Bug?

*Answer:* No, that is the intended behavior. `/plan open` brings up the current session's plan in one of two places: the sidebar or your editor. When it uses your editor, Claude Code also turns on plan mode, which is what you saw.

```
/plan open
```

Run this form in a local terminal session. It differs from `/plan` with a description, such as `/plan fix the auth bug`, which has Claude write a plan starting with that task.